**Fixing a `PATH` entry that stops a Claude Code watch**

A stray colon that leaves an empty `PATH` entry can stop Claude from starting a watch on your pull request. Drop the flagged entry or spell it out as a full path everywhere `PATH` is defined: the shell profile or Windows environment variables, plus any `env` block in Claude Code settings. Native Windows users should also take the line that adds it, for example `./node_modules/.bin`, out of hooks, `~/.bashrc`, and `~/.bash_profile`. After quitting, relaunch from a new terminal and enter `/steward`. The message contains `on your PATH`, as in `entry 2 of 9 on your PATH is empty (a stray colon)`.